**`page.wait_for_load_state('networkidle')` before inspection**

`page.wait_for_load_state('networkidle')` is the Playwright call that Anthropic's webapp-testing skill says to make before inspecting the DOM of a dynamic app. The skill marks it as critical, since the wait gives the page's JavaScript time to execute. Inspecting the DOM before this wait is the mistake that the skill names as its common pitfall.

```python
page.goto('http://localhost:5173')
page.wait_for_load_state('networkidle')
content = page.content()
```